This payload illustrates a Claude Platform OAuth (beta) client assertion, the JWT from your identity provider that authenticates your app:

```json
{
  "iss": "https://idp.example.com",
  "sub": "workload:prod:claude-integration-backend",
  "aud": "https://auth.claude.com",
  "iat": 1791230000,
  "exp": 1791230300
}
```

All five claims shown are required. Treat the `aud` here as a sample: the real value is your app's own **Expected audience**, which appears on the app's **Client authentication** tab.